Sparse or missing citations in a Claude API response can trace back to the wording of the prompt. A request that tells a model such as `claude-opus-5-6` to reply with nothing but JSON may yield only a few citations, or none, even with `citations.enabled` set to `true`. JSON-only prompts are the known exception to automatic citing of `search_result` blocks, the blocks that carry a developer's retrieved documents.